The `/discord:configure` skill in the Discord plugin for Claude Code declares four allowed tools in its frontmatter:

```yaml
allowed-tools:
  - Read
  - Write
  - Bash(ls *)
  - Bash(mkdir *)
```

What the skill does depends on the arguments it receives. With none, it shows status and guidance. Given a bot token, as in `/discord:configure <token>`, it saves that token. Given the word `clear`, it removes the token.